**Q: User clicks the Claude button on my site. What's my code responsible for?**

Three jobs per click. With Sign in with Claude (beta), you place a Claude sign-in button on your login page, and each time someone clicks it, your app does the following:

1. Sends the user to Claude.
2. Exchanges the code that comes back for an ID token, a signed token with the details that the user approved.
3. Finds the user's existing account or creates one.

The last step is why one button serves both returning users and new sign-ups. The sequence is an OpenID Connect authorization code flow with PKCE (Proof Key for Code Exchange), with Anthropic as the OpenID provider.